**Q: People keep saying "harness" when they talk about agents. What does it mean, and what did it replace?**

Anthropic's July 2026 article on Outtake, the cybersecurity company that built the Recon Agent investigator on Claude, defines a harness as "a supportive environment of memory, tools, skills, and guardrails." The article contrasts it with the early days of agents, when builders scripted agent behavior in advance. They used hardcoded, deterministic, step-by-step paths to keep an agent from going off the rails. Those elaborate workflows, the article says, are now being replaced by a harness. Outtake itself used Claude Code as its initial harness for the Recon Agent, then moved to the Claude Agent SDK as a production-grade one.